Recorded lectures stored next to their notes and diagrams need an embedding model that accepts video along with text and images. Voyage AI's older multimodal model, `voyage-multimodal-3`, covers text interleaved with content-rich images such as PDF screenshots, slides, tables, and figures. Video support belongs to its successor, which vectorizes all three media when they are interleaved. A developer indexing such material for Claude would call `multimodal_embed()` with `voyage-multimodal-3.5`.